A `TracerProvider` from OpenTelemetry reaches an Anthropic Python SDK client by either of two routes. The first is registration: call `trace.set_tracer_provider(provider)` before the first call to be traced and create a plain `Anthropic()` client. The second names a specific provider on the client, under the `tracer_provider` key of its `open_telemetry` option.

```python
from anthropic import Anthropic
from opentelemetry import trace

# Route 1: registered provider
trace.set_tracer_provider(provider)
client = Anthropic()

# Route 2: provider named on the client
client = Anthropic(open_telemetry={"tracer_provider": provider})
```